Strict-test jurisdictions, contested prongs of a classification test, and prior-audit situations should always receive human review before a worker engagement begins. On close calls like these, an automated analysis of employee versus contractor status does not replace outside counsel. That limit is stated by the `worker-classification` skill about itself, in the employment-legal plugin of Anthropic's claude-for-legal GitHub repository.